Grid-only ownership describes a Slack workspace that your organization owns solely through its connection to an Enterprise Grid, Slack's group of workspaces under one company. Until Claude Tag holds a settings record for that workspace, the Claude Tag API (beta, Claude Enterprise only) returns `404` for filtering List Slack Workspaces by its Slack ID, for listing its channels, and for looking up a channel in it that isn't set up. Setting up a channel there still works. It also sets up the workspace with no settings, and the API then treats it like any other workspace.